**`:"session.status_terminated"` and `:"session.status_idle"` as loop exits (Ruby SDK)**

`:"session.status_terminated"` and `:"session.status_idle"` are the two event types on which a Ruby loop over a Claude Managed Agents (beta) stream calls `break`. The first ends the loop unconditionally. The second ends it only if `event.stop_reason.type` differs from `:requires_action`, the reason that means the session awaits the client.

```ruby
stream.each do |event|
  case event.type
  in :"session.status_idle"
    break unless event.stop_reason.type == :requires_action
  in :"session.status_terminated"
    break
  else
    # other handling
  end
end
```